Anthropic's text watermark comes with one instruction for developers who require it in their output: omit `temperature`, `top_p`, and `top_k` from Claude API requests. The watermark is the mark on text from supported Claude models, and the three named fields are sampling parameters. The instruction holds for Claude Opus 4.6, Claude Sonnet 4.6, Claude Opus 4.5, Claude Sonnet 4.5, Claude Haiku 4.5, and Claude Opus 3 (model access on request). A non-default value for any of them might cost the output its watermark.